A call or email with a client can set a due date, as in "client said they need to respond by Friday". Anthropic's legal-clinic plugin for law school clinics handles that moment by linking its contact log to its deadlines skill. When a logged communication establishes a deadline, Claude is instructed to offer `/deadlines --add`, written in its fully qualified form as `/legal-clinic:deadlines --add`. The instruction comes from `/client-comms-log`, a skill in the claude-for-legal GitHub repository.